A developer at an online garden supply shop is setting up an assistant for the back-office staff and needs to know which instructions apply when someone asks for a spring promotion or a report on last month's ads. In Anthropic's GitHub repository anthropics/commerce-agents, the merchant agent, which a business's staff use to run the back office, handles this with its marketing-campaigns skill, in `merchant-agent/skills/marketing-campaigns/SKILL.md`.

The skill covers drafting campaigns and ads as staged drafts, meaning drafts held until a person approves them: acquisition and seasonal pushes, win-backs, pre-arrival, presale and last-call sends. It also covers choosing audiences and placements by intent, allocating budget across campaigns, and reviewing campaign results with their attribution caveats. Its description says it is not needed for listing copy or overall performance questions, so a request to rewrite a product page falls outside it.